The Jotform Sign plugin for Claude, which creates, shares, and edits e-signature documents, lists eleven tools on its marketplace page. In the order listed, they begin with `create_sign_document` and end with `search`. The full set of tool names is shown below exactly as the listing gives them.

```
create_sign_document
display_sign_document
edit_sign_document
update_sign_document_content
get_signers
update_signer
get_signing_status
send_for_signature
list_submissions
mcp_app_request
search
```